An aquarium's exhibit-photo catalog marks failed downloads by pulling the identifier out of the error text and updating the matching database row. No row ever matches. The request named a `claude_file_...` ID, and the Claude Compliance API replied:

```text
File not found: 0d3b8f72-6c1e-4a59-b2de-7f4c9a1e5b60
```

The value after the colon is the file's underlying UUID, not the ID sent in the request. Both the file endpoints and the generated-file endpoints return this 404 `not_found_error` body for a `claude_file_...` ID when the file was deleted or does not exist in an organization that the key can read.

The catalog should carry the requested `claude_file_...` ID alongside each call and use it to update the row. For classifying the failure, the status code and `error.type` are the values to match, because message text might be reworded.